A marketer who wants to set Meta Ads and Google Ads spend beside Google Analytics 4 (GA4) sessions and revenue from Shopify or HubSpot can ask for that comparison in one question, according to the Claude marketplace listing for Windsor.ai. That listing gives the plugin's uses as cross-channel reporting, SEO, social media, PPC, CRM and ecommerce, and it says the work can span a single ad account or several of them.